**Q: "Can't access this organization" when linking my Claude account for Claude Tag in Slack. Fix?**

Start with the address shown after **Signed in as** on that claude.ai page.

1. If it isn't your work claude.ai account, select **Sign in with a different account** on the same page and sign in with the work account. Then go back to Slack and select **Connect Claude account** again.
2. If it's already your work account, ask your Claude admin to check that you're a member of the organization. After that, select **Connect Claude account** once more.

The Claude admin is whoever manages your organization's Claude account at claude.ai, and that is often a different person from your Slack administrator.